**The parts of the AirOps agent runtime**

AirOps, a marketing content platform, built its agent runtime on Claude and the Claude Agent SDK. Anthropic's case study describes these components.

**Playbooks.** A playbook is a set of execution instructions that lets an agent behave dynamically and adaptively. Claude reads it, decides which AirOps tools to call, and executes across sections without being bound to a fixed order.

**Sub-agents.** The SDK supplies sub-agents, each with an isolated context window, and AirOps assigns them subtasks such as research, drafting and evaluation. "Sub-agents are a must-have for managing the context window," CEO Alex Halliday said. "Context management has been the single biggest thing that improved our quality."

**Hooks.** At specific points in a workflow, AirOps uses hooks to add determinism and validation. Everywhere else the agent keeps its autonomous behavior.

**The governed environment.** AirOps built this layer itself, on top of the SDK. It controls five things: what the agent knows, how it plans, what it can act on via MCP, which brand and quality rules it follows, and how it coordinates with other agents and with humans. Halliday sees the lasting value here. Any team can copy a good prompt, he argued, whereas the harness, the brand context and the accumulated decision history provide "compounding value to customers."

**The models.** A single generation step can combine brand voice guidelines, SEO constraints, competitive positioning and factual grounding. Halliday said the team found that Claude reliably handled complex requirements without losing coherence. AirOps also uses Opus and Sonnet models, whose versions the case study does not name, to help design and configure customers' content workflows within the platform.